Raindrop's MCP server in the Claude marketplace has several tools concerned with signals, one of the kinds of Raindrop data users can query. They are `create_signal`, `create_rql_signal`, `auto_tune_code_signal`, and `apply_auto_tune_run`. Alongside these, the server's tool list also contains `count_matches` and `dismiss_stumble`.